**How to prepare a Claude cost-reduction search before spending on eval runs**

This checklist is for a team that has an eval for its Claude-powered app and wants lower cost at equal or better quality. All four steps happen before round 1.

1. **Fix the pricing basis and write it down.** State which price sheet applies, whether costs are cache-adjusted, and whether prices are promo or standard. One run's reported cost can differ severalfold from one basis to another. Cache-adjusted and flat accountings of the same run pull apart quickly when the cache rate is high.

2. **Do the arithmetic on paper.** Take the rate card and work out what each candidate configuration would cost. This can rule out entire configurations without a single eval run.

3. **Put cost in the objective.** An optimizer, meaning whatever proposes and selects candidate changes each round, optimizes exactly what is registered. One measured search climbed on quality alone and raised cost per deliverable by 75%. When the goal is cost subject to quality, the three adoption gates are the objective. The quality band keeps the held-out score within a named band of the incumbent. The cost margin requires the candidate to be strictly cheaper beyond a registered margin. The mechanism gate requires the predicted mechanism to show up in the measurements. Write all three into the plan sign-off.

4. **Repeat the unchanged configuration.** Use the repeats to set the noise bar, a number for how big a delta has to be before anyone believes it.